# Worked example: a Claude plugin's path from builder to terminal

This example follows one Claude plugin through two people. A plugin bundles skills, MCP connectors, and commands and agents into a single unit that can be added to Claude.

**Step 1: Priya builds it.** On the plugins page at claude.ai/customize/plugins, **Add** offers her **Create with Claude**, which starts a conversation where Claude builds the plugin with her, and **Create a plugin**, which opens an editor for writing its files directly. A plugin can also be built as a folder for other people to install.

**Step 2: Priya publishes it.** She wants people outside her team to find the plugin, so she submits it to Anthropic's directory.

**Step 3: Anthropic checks it.** The plugin isn't listed the moment she submits. Anthropic's check comes first, and listing follows. Later versions are covered too, since each version of a directory plugin goes through automated validation and a security scan.

**Step 4: Marco adds it.** After publication, people on Free, Pro, Max, Ultra, Team, and Enterprise plans can find it. Marco adds it from the plugins page in claude.ai, and it is saved to his account.

**Step 5: Marco switches to Claude Code.** He doesn't install it again, because plugins on his account are also available in Claude Code. When he manages plugins from the Claude Code command line, the ones synced from his account, including Priya's, are among those he can manage.

**Step 6: an update arrives.** When a new version syncs from the directory, Marco gets it on his account automatically, with nothing to accept.